Both Amazon Bedrock options offer client-side fallback, the Claude SDK middleware that retries refused requests, in beta on the Messages API, but their model lists aren't identical. They share seven models: Claude Fable 5.1, Mythos 5.1, Fable 5, Opus 5.5, Opus 5, Sonnet 5.5, and Haiku 5.5. Amazon Bedrock alone adds Claude Mythos 5, for eight in total. Amazon Bedrock (bedrock-runtime) alone adds Claude Fable 5.2, Mythos 5.2, Opus 5.6, and Sonnet 5.6, for eleven.